**RoomieAI messages in the Common Room contact-actions skill**

Common Room's partner-built plugin, published in Anthropic's knowledge-work-plugins repository, connects Claude to Common Room's MCP server. Its contact-actions skill takes an audience of contacts and enrolls them in a sequence or campaign, adds them to a call list, or exports them to a CRM. An audience is either a list of 1–50 named contacts or a filter run, built from a segment, filter or signal, of up to 1,000 contacts. The kind of audience decides how much control the seller has over message text.

When named contacts are being enrolled and the destination uses RoomieAI prompts, meaning RoomieAI writes the messages, the skill tells Claude to offer a review before anything is sent. Claude fetches the drafts with commonroom_get_message_drafts, which it calls for 10 contacts at a time until every named contact has been covered, and then applies whatever edits the seller makes.

Those edits outlast the run. The skill states that an edit is saved on the contact and reused when that contact is enrolled again later. Filter runs work differently: they cannot carry edits. For any contact without a saved edit, RoomieAI writes the message at send time, and Claude is instructed to tell the seller so.

One destination is an exception to the editing flow. A Salesloft AI email task is a RoomieAI email that its owner reviews and sends from Salesloft. For this destination the skill treats drafts as a preview only. Claude leaves messages out of the run and tells the seller that the place to edit the email is Salesloft, before sending it.